Swallowing every 400 error would leave a caller unaware that all retries of a refused Claude request had failed. Python recovery code for the fallback credit beta (`fallback-credit-2026-07-01`) therefore ignores the error only while more attempts remain, and it stops at the first success. Counting from one makes the final attempt easy to spot with `index == len(attempts)`. Below, `send` wraps `client.beta.messages.create`, and `attempts` holds pairs of messages and token.

```python
numbered = enumerate(attempts, start=1)
for index, (retry_messages, retry_token) in numbered:
    try:
        response = send("claude-opus-4-8", retry_messages, retry_token)
        break
    except anthropic.BadRequestError:
        if index == len(attempts):
            raise
```